A PNG chart on disk can be sent to Claude from Rust by reading it with `tokio::fs::read("chart.png").await?` and passing the bytes to `ImageBlockParam::from_bytes(chart, Base64ImageSourceMediaType::Png)`. A picture on the web goes through `ImageBlockParam::from_url(url)`, and base64 data through `ImageBlockParam::from_base64(data, Base64ImageSourceMediaType::Png)`. A file that was already uploaded is referenced by ID, as in `DocumentBlockParam::from_file_id("file_abc123")`. These four origins are the ones from which the Anthropic Rust SDK (beta) creates images and documents for the Claude API, using `ImageBlockParam` and `DocumentBlockParam`.